**Avoiding the legacy TLS default in front of Claude apps gateway**

TLS 1.0 and 1.1 are still accepted by an Application Load Balancer (ALB) listener created without an SSL policy, because the default is the legacy `ELBSecurityPolicy-2016-08`. The worked ECS Fargate example for Claude apps gateway, which Claude Code developers sign in to over HTTPS, avoids that fallback on its port 443 listener. It attaches your ACM certificate, forwards to the target group in `$TG_ARN`, and sets a modern TLS floor on the ALB in `$ALB_ARN` by passing `ELBSecurityPolicy-TLS13-1-2-2021-06` to `--ssl-policy`:

```bash
aws elbv2 create-listener --load-balancer-arn "$ALB_ARN" \
  --protocol HTTPS --port 443 \
  --ssl-policy ELBSecurityPolicy-TLS13-1-2-2021-06 \
  --certificates CertificateArn=<your-acm-certificate-arn> \
  --default-actions Type=forward,TargetGroupArn="$TG_ARN"
```